# Decision guide: will this Claude Code workflow pause or fail at a usage limit?

When an agent in a Claude Code dynamic workflow (a script that coordinates many subagents) reaches your claude.ai usage limit, either the run pauses until the reset or the agent fails. Pausing needs Claude Code v2.1.271 or later, or v2.1.319 or later in the Desktop Code tab. It also needs a yes to every question below, and a single no means the affected agent fails.

**1. Is the session signed in with a claude.ai subscription without usage-based billing?**

**2. Is the session type eligible?**

| Session type | Exclusions |
| :- | :- |
| Interactive terminal session | Non-interactive mode with `claude -p` or the Agent SDK, background sessions, Remote Control sessions, agent team teammate sessions |
| Local session you started in the Code tab | SSH, WSL, and scheduled task sessions, sessions started from Remote Control or through a corporate launcher, any session while `CLAUDE_CODE_DISABLE_NONESSENTIAL_TRAFFIC` is set |

**3. Is `autoContinueAtUsageLimit` on?** The same setting governs whether the session itself waits for a reset. Leave it on for the whole wait, because turning it off ends the wait and the waiting agents fail.

**4. In the Code tab, is the "Auto-continue when limits reset" checkbox on the session-limit card checked?** It is by default. With it unchecked, Code tab runs stop pausing, except where managed settings set `autoContinueAtUsageLimit` to `true`.

**5. Is the reset no more than 24 hours away?** A weekly limit may reset later than that.

**6. Has the run waited fewer than two times?** A third encounter with the limit fails the agent.

Where any answer was no and agents failed, wait for the reset and then ask Claude to relaunch the workflow.